A developer of a construction-estimating tool spins up a second Claude organization to play the paying customer. The approval and the code exchange go through, but requests charged to it come back refused with `user_profile_not_billable`.

In Linked billing (Claude Platform OAuth, beta), that error can mean that the customer's organization can't be billed, for example because nobody set up billing for it. The code appears in `error.details.error_code` on `/v1/messages` for requests whose `billing_policy` has `bill_to` set to `"user_profile"`. The Claude API refuses such a request and doesn't charge you in the customer's place.

The first thing to check is the linked organization's billing. A test customer must pay Anthropic directly, either through invoiced billing or with credit that can pay for these requests.